# Questions and answers: models and thinking in Claude Commerce Agents

**Which models does Anthropic's `commerce-agents` repository use out of the box?**
The shopping agent's `model` is `claude-sonnet-5-5` and the merchant agent's `model` is `claude-opus-5-5`. The `memory_model` field defaults to `claude-haiku-4-5-20251001`. These ids are written the same way on the Anthropic API and on gateways.

**Which calls send thinking?**
Every call on `model` does, and so does the merchant's analysis delegate, which runs on `analysis_model`. Two config values shape the request: `thinking_mode` gives the mode, and the role config's `thinking_effort` gives the effort.

**Which modes can be chosen?**
The default is `adaptive`, which every model from 4.6 on accepts. A second mode, `between_tools`, works only with the models that document it.

**Can thinking be turned off?**
Setting `thinking_effort` to `None` turns it off, and a model older than 4.6 needs that setting. The 5.5 models behave differently: they always think, so with `None` they run at `low` instead. The default `model` of both roles, `claude-sonnet-5-5` and `claude-opus-5-5`, is a 5.5 model.

**How does the effort reach the other runtimes?**
The Agent SDK runtimes pass it as `options.effort`. The manifests carry it as `model.effort`, since an id given bare would run at whatever effort the platform uses by default.